**Choosing which tool hands over a file**

Malik develops a Claude connector for a gym-booking system. His first idea is to attach a member spreadsheet to the tool that cancels classes, and to attach a diagnostic file whenever a tool fails.

Neither plan suits file downloads, which use the experimental MCP File Uploads and Downloads extension (breaking changes expected). A download target is the entry in the result's `_meta` that tells Anthropic's servers where to get a file. Three rules decide where it goes:

* Return it from a tool that is meant to hand over a file, such as an export.
* Return it in a result without `isError: true`.
* Make that tool safe to repeat.

Malik therefore builds a separate export tool that only produces the member spreadsheet, so running it twice does no harm. His failure results carry a text explanation and no download target.